**`str_replace_based_edit_tool` in a Messages API response**

`str_replace_based_edit_tool` is the name carried by `tool_use` blocks when Claude calls the Claude API text editor tool. A response asking for an edit ends with `stop_reason: "tool_use"`, and the block's `input` spells out the change. Here `claude-opus-5-6` asks to add a missing colon in `primes.py`:

```json
{
  "type": "tool_use",
  "id": "toolu_01PqRsTuVwXyZAbCdEfGh",
  "name": "str_replace_based_edit_tool",
  "input": {
    "command": "str_replace",
    "path": "primes.py",
    "old_str": "    for num in range(2, limit + 1)",
    "new_str": "    for num in range(2, limit + 1):"
  }
}
```

The block is only a request. The file stays as it was until the developer's application performs the replacement.